# Decision Guide: Choosing a `keepAlive` for an MCP Task

In SEP-1686 (Tasks, created 2025-10-20), the historical Model Context Protocol proposal for the experimental tasks feature of the `2025-11-25` specification, `keepAlive` is the time in milliseconds that results remain available after a task completes. The requestor asks for a value in the `modelcontextprotocol.io/task` metadata, and the receiver, which executes the task, retains the results.

**Is the operation sensitive?** The proposal warns that results may persist longer than the original request took to execute. For sensitive operations, a requestor should think carefully about the security implications of extended retention. It may want to fetch results promptly and ask for a shorter `keepAlive`.

**Will the result be fetched much later?** A longer value can be requested, but it may meet a ceiling. Receivers SHOULD enforce a maximum `keepAlive` to prevent indefinite retention and SHOULD document it. They SHOULD also enforce and document a limit on concurrent tasks per requestor, clean up expired tasks promptly, and run monitoring and alerting on resource usage.

**What retention is in effect?** Entries in the `tasks` array of a `tasks/list` response report it. Each has `taskId`, `status` and `keepAlive`, where `null` stands for unlimited retention. Entries can also include `pollFrequency`, a suggested polling interval in milliseconds, and `error`, a message for `failed` tasks. An optional `nextCursor` points to the next page and is omitted when nothing is left.

**What happens after expiry?** Plan for two possible replies, both with JSON-RPC code `-32602`: "Failed to retrieve task: Task has expired", or "Failed to retrieve task: Task not found". The second is compliant when the receiver has purged the task, because it is not required to keep task metadata indefinitely.